Daylight saving transitions change how often a Claude Managed Agents scheduled deployment (beta header `managed-agents-2026-04-01`) fires, because its cron schedule matches literal wall-clock time. On the spring-forward day, a local time that does not exist, such as 2 AM, is skipped. On the fall-back day, a local time that occurs twice fires twice. Where a missed or duplicate execution is unacceptable, schedule in UTC or pick a time outside the 1-3 AM local window.